`/rewind` takes a Claude Code session back to an earlier point. You can roll back the conversation, the code, or both together. The same command can also summarize from a message you select. It is connected to Claude Code's checkpointing feature, and it answers to two aliases, `/checkpoint` and `/undo`.

```text
/rewind
```